"Upload custom apps", under Settings, Integrated apps at admin.microsoft.com, is the entry point for IT administrators whose organization has the Office Store disabled. From there the administrator picks "Office Add-in" and "I have a manifest file on this device", then uploads the manifest XML. Four assignment choices follow: the entire organization, specific users, specific groups, or only the administrator for admin testing. Selecting "Deploy" after a review of the settings completes the custom manifest deployment of Claude for PowerPoint.